**How Claude's files can reach OneDrive without a connector write permission**

Files that Claude creates can arrive in OneDrive even when the Microsoft 365 connector in Claude for Government is read-only. The path is local: while working in Cowork or Code, Claude writes to a folder on the member's machine, and OneDrive sync uploads the files if it covers that folder. The write permissions chosen under **Access** on the **Microsoft 365** card don't affect this, since their scope ends at the connector. The control for restricting members' folder choices is **Allowed workspace folders**.